A garden-center chatbot has to check stock levels before answering questions such as "Do you have fig trees?" The Java team asked Claude to write a magic phrase whenever a lookup is needed, and they scan replies for it with regular expressions. The product name is hard to extract reliably.

Tool use with Claude is the Claude API feature built for this. It integrates external tools and functions directly into the model's responses. In place of plain text, the model can output instructions for calling a tool or function, parameters included, when that is appropriate. The developer defines a JSON schema for each tool, and the model uses the schemas to determine when and how to use the tools.

The team defines a stock-lookup tool whose schema has a product parameter. In the Anthropic Java SDK, they can also have the tool derived from a Java class and add it with `MessageCreateParams.Builder.addTool(Class<T>)`.